A grade that is not a number halts `compare.py`, the script for comparing two eval runs in Anthropic's single agent loop kit (anthropics/single-agent-loop-kit). Names taken from input are escaped by the kit's scripts before being printed. Two skills sharing a name, or a skill linking out of the folder, are refused by its skill loaders. Each of these behaviors was added after the two runs of the kit's example on a real model, and the checking done on them was offline only.